To run Opus in one terminal and Sonnet in another at the same time, choose each Claude Code session's model at launch. Switching with `/model <name>` is a poor fit here, as it saves the choice as your default for new sessions. Two settings are limited to the session they start: the `ANTHROPIC_MODEL` environment variable and the `--model` flag. Give each terminal its own flag.

First terminal:

```bash
claude --model opus
```

Second terminal:

```bash
claude --model sonnet
```